**Heard that token budgets raise costs on Claude Fable 5.2. Should I turn off the task budgets beta?**

That finding doesn't tell you either way, because it is about something else. Anthropic's result covers text that a harness writes into the prompt, showing the model a token budget for the task and how much of it remains. On coding tasks at `high` and `xhigh` effort, removing a large budget of that kind reduced cost on Claude Fable 5.2 with equivalent performance.

Task budgets are a separate, beta feature of the Claude API, and the testing did not include them. So apply the advice to budget text in your prompts, and don't read it as evidence for or against the API's task budgets.